# Worked Example: What Can Priya's Organization See in Her Claude for Work Account?

**Situation.** Priya joins a design firm that has a Claude Team plan, one of the two Claude for Work plans (the other is Enterprise). In her first week she chats with Claude about a project brief and uploads two files. She then wonders who manages this material and whether the firm can obtain it.

**Step 1: Find who manages the account.** On a Team or Enterprise plan, the organization designates a Primary Owner. That person manages Priya's Work account and all data associated with it.

**Step 2: Identify how access happens.** The Primary Owner has the ability to request access to a member's user data through data exports.

**Step 3: Match her activity to what an export may hold.**

| Priya's activity | Export category that may contain it |
|---|---|
| Chats about the brief | Conversations with Claude |
| The two files | Uploaded files |
| Her use of the account | Usage patterns |

**Step 4: Recall what she was already told.** Details about data access and control were shared with Priya when her Claude for Work plan account was set up.

**Step 5: Decide where remaining questions go.** For questions about data privacy in a Claude for Work plan account, Anthropic encourages members to contact their organization's account owner or owners.

**Result.** The firm's Primary Owner can request an export that may include Priya's conversations, files and usage patterns. The same reasoning holds for a member of an Enterprise plan.